Last quarter's adoption chart at a design agency has gaps. The developer builds it by fetching today's Claude Enterprise member list and then querying activity for each person on it, and the seasonal freelancers who did much of that quarter's work are missing.

The Compliance API's List organization users endpoint describes the present only. A user appears there while they are an active member of the organization, and removed users are dropped from the list immediately.

Their history has not vanished. It remains queryable through the Activity Feed for the full retention window, indexed by the same `user_...` ID the person had as a member. The chart should stop treating the current list as the complete set of people. The developer can save each `id` with its `full_name` whenever the list is fetched, then pass former members' IDs to the Activity Feed's `actor_ids[]` filter.